**`http-intake.logs.us5.datadoghq.com` in Claude Code**

`http-intake.logs.us5.datadoghq.com` receives operational telemetry events from Claude Code. The CLI sends them only when it uses the Anthropic API or an LLM gateway at `ANTHROPIC_BASE_URL`. A CLI configured for Amazon Bedrock, Google Cloud's Agent Platform, or Microsoft Foundry sends nothing to this host. The telemetry is optional, and either `DISABLE_TELEMETRY` or `DO_NOT_TRACK` disables it.